The list of runs that have errors is the starting point for repairing a scheduled deployment (an agent run at set times) on self-hosted Claude Managed Agents, and you retrieve it with the server API key. One cause that appears there is a dependency, such as a vault, that has been archived or is missing. In that case the server refuses the run and also pauses the schedule. Each listed error tells you what to fix so that the deployment can start sessions again.